Some tool calls make sense only after earlier results are known. Looking up a custom budget exception, for instance, is needed only for employees whose spending went past the standard limit. A workflow shaped like this suits an approach where Claude's code, running in the code execution environment, calls the first tools, inspects what came back and decides which follow-up calls to make. On the Claude API, dependencies between calls are one of the signals for using Programmatic Tool Calling (PTC).